**Onboarding memo: three habits for our Claude prompts**

Welcome to the team. We run a language-learning app on Claude with two parts: a back-office job that turns news articles into graded lessons, and a tutor character called Inés who chats with learners. Three habits cover most of what you will review.

**Split big jobs.** Lesson building involves simplifying the text, picking vocabulary, writing questions and producing an answer key. We don't send that as one prompt. We use prompt chaining, which breaks a complex task into smaller, consistent subtasks and gives each subtask a prompt of its own. When a workflow is scaled up, as ours is across every article we process, inconsistency errors are the concern, and limiting each prompt to a single subtask reduces them. If you find yourself adding a fifth duty to an existing prompt, propose a new link in the chain instead.

**Describe characters generously.** The description of Inés covers her personality, her background and her quirks, down to her habit of praising a good guess before correcting it. Please don't trim this for brevity. Detailed information helps the model emulate a character's traits and also generalize them.

**Choose how much of a sample reply to write.** Our scenario guidelines pair a common situation with the reply we expect from Inés. A guideline may give a full sentence or just the first few words. Anthropic's AcmeBot example, an enterprise chatbot prompt for Claude, shows both. For questions about the IP of its company, AcmeTechCo, it provides the complete line "I cannot disclose TechCo's proprietary information." For best-practice questions it offers only "Per ISO/IEC 25010, we prioritize..." and for an unclear document only "To ensure accuracy, please clarify section 3.2..." Either style is acceptable in a pull request.